**Q: Scheduled tasks run in the cloud, right? So I can close my laptop and go home?**

No. In Claude Desktop on third-party (3P), scheduled tasks (saved prompts that run on a schedule) run locally, and your device must be awake with the app open. The exception is a deployment that runs every session on a server and none on the device. There, the server keeps and runs the tasks.

To keep your device ready, turn on two toggles in **Settings > Desktop app**:

- **Keep computer awake**: the device doesn't go to sleep when idle while Claude Desktop is open. Closing a laptop's lid still puts it to sleep.
- **Run on startup**: Claude Desktop opens when you log in to the device.